User trust was the benefit Notion cited for putting Claude-branded agents in its workspace. Teams can implement Claude Managed Agents as Claude-branded agents, as an unbranded engine behind their own agent, or as internal agents. Asked by Anthropic why Notion took the first route, product manager Eric Liu answered in part, "The benefit of bringing in Claude is people trust the intelligence of the model and the experience."